**Q: My output preference is "best for skill." I'm guessing tax-season-organizer gives me the HTML page in that case, right?**

Yes, that guess is correct. When the `Output preference` in the `## Business context` block is "best for skill," the tax-season-organizer skill in Anthropic's small-business plugin uses the visual artifact, an HTML page in the house style. The skill gives its reason: this output is "a status page over accountant-bound documents." The page summarizes the quarterly estimate or the 1099 package, with the deadline, the assumptions table and any missing W-9s, while the documents going to the accountant keep the structure defined in `reference/output-formats.md`. The visual artifact is also the skill's default format, so "best for skill" and the default lead to the same kind of page.